Having left a large firm to start his own bookkeeping practice, Kwame wants to try working on his first clients' QuickBooks books from Claude. He is watching costs, and he has never signed up for Intuit's product for accounting firms. He wonders whether registering will cost him anything. The relevant connector is Intuit Accountant Suite, which lets accounting and bookkeeping firms categorize, reconcile, close and report on client books. Its listing in the Claude marketplace addresses his situation: "If you don’t have an Intuit Accountant Suite account, you can create one for free." According to that listing, then, Kwame can create the account at no charge. The statement concerns creating the Intuit Accountant Suite account. The connector itself is added from its marketplace page with "Add to Claude."